Common Room is a plugin listed in the Claude marketplace on claude.com. Its listing says the plugin turns Common Room into a "GTM copilot", where GTM stands for go-to-market. The listing names three headline jobs: researching accounts and contacts, prepping for calls with attendee profiles and talking points, and drafting personalized outreach across email, LinkedIn, and phone.